Demanding coding or agentic work on Claude Opus 5 is the case for stepping up from the `high` default to `xhigh`, and a task worth unconstrained token spending is the case for `max`. In the other direction, `medium` and `low` cut cost and response time and deserve liberal use where evals show quality holding. An application moved from an earlier model should rerun its evals across the levels instead of reusing old values. All five levels are available through effort, the parameter that sets how many tokens Claude Opus 5 spends.